Autocomplete shows nothing useful when a Java developer on a stadium concessions planner hunts for a method that skips straight to Claude's last reply. A colleague's Python version did it with one call.

No such method exists in Java. The Java SDK includes the beta tool runner, `BetaToolRunner`, which runs tools automatically as Claude requests them, but it has no `until_done()` shortcut like Python's. The way to get the final message is to iterate until the runner is exhausted and hold on to the last message. Here `getWeather` and `calculateSum` are `BetaRunnableTool` objects:

```java
BetaToolRunner runner = client.beta()
    .messages()
    .toolRunner(MessageCreateParams.builder()
        .model(Model.CLAUDE_OPUS_5_6)
        .maxTokens(1024)
        .addUserMessage("Weather in Denver, CO? And 400 + 250 cases?")
        .addTool(getWeather)
        .addTool(calculateSum)
        .build());

BetaMessage finalMessage = null;
for (BetaMessage message : runner) {
    finalMessage = message;
}
for (BetaContentBlock block : finalMessage.content()) {
    block.text().ifPresent(textBlock -> IO.println(textBlock.text()));
}
```